**Claude Docs: API overview page**

Claude Docs is the site where Anthropic publishes the documentation for the Claude API. API stands for application programming interface, the means by which a program communicates with a service. The overview page for the API sits at https://docs.claude.com/en/api/overview. A developer who wants to read about Anthropic's API can open that address to reach the API documentation on Claude Docs.